An eval for a code-review assistant ran to completion, yet the report's table shows only dashes where scores belong. The developer's runner, the script that runs the app on each input, writes each case's grade as a single bare value.

The report in the claude-api skill's `/claude-api build-eval` workflow expects the runner's `grade` output to be a dict of the form `{metric_id: number}`: each key is a metric's id and each value is its numeric score. In any other form, the declared metric columns in the full viewer's Eval table show dashes.

He changes the runner so that `grade` maps each metric id to a number, then rebuilds `report.html` with `build-report.mjs`. To confirm the fix, he clicks into one passing case and one failing case in the Eval table and checks that every declared metric column holds a number.